A solutions architect at a retailer has been asked to design software in which Claude acts as an agent, and possibly several agents working together, on Google Cloud's Vertex AI. She cannot wait for a live event and wants sessions she can watch this week.

Three on-demand webinars in the "Build faster with Claude on Google Cloud" series from Anthropic and Google Cloud deal with building agents on Vertex AI:

- "Building agents with Claude on Google Cloud's Vertex AI"
- "Deploying multi-agent systems using MCP and A2A with Claude on Vertex AI"
- "Building with Advanced Agent Capabilities for Claude on Vertex AI"

All three are on demand, so she can watch them on her own schedule. For the design with several agents, the title that names multi-agent systems, MCP and A2A is the closest match.